**When `run` must check its own input**

A tool's `run` code can be called with a required field absent, or with an arbitrary parsed object, when `eager_input_streaming` has disabled the Claude API's input validation and the SDK helper does not fill the gap. The fix is either a schema check at the start of `run` or not setting the flag on that tool. Among Tool Runner (beta) helpers, absent required fields slip past Go struct tags, Ruby `BaseTool` and Java annotated classes. PHP `BetaRunnableTool` and TypeScript `betaTool()` simply forward the parsed result.